Matching Claude Tag API error messages as fixed strings won't always work, because the braces in a documented message, as in `settings.{setting}: {reason}`, stand for text that changes. The word "place" in these messages covers either a channel or a workspace. A client also needs a fallback branch: if `error.details.error_code` holds a value that isn't documented, act on the response's HTTP status. The Claude Tag API is in beta and limited to Claude Enterprise organizations.